A retry loop that keeps returning Claude's finished reply to the Messages API, adding nothing new, won't get further output: Claude has determined that it is done, and it stays done. That determination is especially likely following tool results. What comes back, for example from a request to `claude-opus-5-6`, is a response of exactly 2–3 tokens that contains no content at all. Its stop reason is the ordinary `end_turn`, and the case is known as an empty response.